**Catching replayed Fusion scripts in claude-for-manufacturing**

Until Fusion restarts, its connector can keep replaying an earlier script into each subsequent call, so a CAD document may end up holding geometry that no one requested. The claude-for-manufacturing plugin (repository anthropics/claude-plugins-official) catches this by listing the document's bodies and sketches both before and after every design step. The finding is attached to the geometry estimate, the handoff that `rfq-to-quote` emits and `quote-build` consumes, so it arrives together with the part description. The contract makes the carrier of that finding mandatory and names it `document_integrity`.